Because the process can't be undone, Anthropic advises a company to identify its parent organization admins before anyone begins. The process itself starts with a proposal: at admin.claude.com, an admin from any organization under the parent names the proposed parent organization admins. The other organizations' admins review and approve, and setup is complete once the final approval comes in. These are the steps for setting up centralized management, the company-wide admin console in Claude Enterprise.